**Can someone show me the smallest Python script that gets an answer out of Claude on Bedrock?**

This file sends one message to Claude Sonnet 5 in Amazon Bedrock through the bedrock-mantle endpoint, using Anthropic's Python SDK (`pip install -U "anthropic[bedrock]"`):

```python
from anthropic import AnthropicBedrockMantle

client = AnthropicBedrockMantle(aws_region="us-east-1")

message = client.messages.create(
    model="anthropic.claude-sonnet-5",
    max_tokens=1024,
    messages=[{"role": "user", "content": "Hello, Claude"}],
)

for block in message.content:
    if block.type == "text":
        print(block.text)
```

The client is the object your code sends requests through, and here it targets the `us-east-1` Region. The `model` line names Claude Sonnet 5 by its model ID. The loop walks through the blocks in `message.content` and prints the text ones. Sign in with `aws sso login`, save the code as `first_reply.py`, and run `python first_reply.py`.